**`Button` element in Claude Code mods**

`Button` is a control the user can press, and pressing it runs the `onPress` callback that the mod supplies. It is available everywhere a mod draws. In the terminal, the first button below appears as `[ Add one ]`. Setting `plain: true` removes the brackets and shows the hotkey, so the second appears as `1: One`. `addOne` and `showTabOne` are the mod's own functions.

```javascript
Button({ key: 'more', label: 'Add one', onPress: addOne })
Button({ key: 'tab-one', label: 'One', hotkey: '1', plain: true, onPress: showTabOne })
```